The Proposal & eSign Proposals plugin, made by Automations.app, is marked Verified under "Developer tier" in the Claude marketplace. The marketplace explains the label this way: "Verified plugins come from developers whose identity Anthropic has verified." The tier is therefore a statement about the developer's identity, and it appears on the listing of this plugin for writing proposals, drafting contracts and preparing them for e-signature.